Gustavo, who has been burned by payment notifications arriving twice, worries that a retried notification could start the same agent session two times.

The Cloudflare Worker demo in anthropics/claude-quickstarts deduplicates webhook deliveries on the event ID. It keeps that record in the isolate's memory and tracks "handled" and "in flight" deliveries separately. Its README calls this best effort, because Cloudflare may serve a retry from another isolate, which has its own memory and has not seen the event. Nothing depends on the deduplication working, for two reasons. Claiming a work item from the queue is atomic on the server. And a session's runner is get-or-create, so a repeated request finds the existing runner rather than making a second one. Gustavo's duplicate delivery may get through the check, but these two properties cover it.